A per-user OpenSSH client for Claude Desktop on Windows (version 4.4212.0 or later) depends on the user's profile folder, because the client that `sshClientPath` names must be in `AppData\Local` under that folder. Claude Desktop refuses a profile folder that is a UNC path, so the per-user client doesn't connect SSH remote sessions for a user with such a profile. Administrators who use profile containers should test one device first.